**Continuing a Claude API response that stopped at a limit (C#)**

When a response stops at a limit before it is finished, a C# application can have the Claude API continue it. That capability is called resumption, and it arrived in Anthropic C# SDK 13.25.0 on 2026-12-22 as a beta: the request carries the `resumption-2026-10-08` beta and has `resumption` enabled. For turns that stop early, the helper that resumes them is `BetaAutoResumeHandler`, and the release also let threads resume a turn from its token. The time the server spends working on a request is controlled by `server_timeout_minutes`, added in the same version.